An auction house withdraws a lot while bidders are chatting with its agent. The developer's workaround pastes "Lot 42 is withdrawn" in front of every later user message.

Claude Managed Agents (beta, header `managed-agents-2026-04-01`) has an event made for this. `system.message` appends privileged system-level context to a session. The context applies to the turn that it accompanies and to all subsequent turns, so the notice is sent once and the prefixing code can go. It also arrives as system-level context, separate from the bidder's own `user.message` content.

Model support is the condition to check. Only some models accept the event. When the primary model is unsupported, the API rejects it with `model_does_not_support_mid_conversation_system`, and the auction app should handle that rejection, since the withdrawal notice was not accepted.